Being "clear" in a prompt to Claude has three parts. The prompt uses simple language that anyone can understand. It states exactly what the writer wants without beating around the bush. It also leads with a straightforward statement of Claude's task. Clarity is one of two principles for a prompt's first line, and the other is directness, which concerns how the request is structured.